**The "Share" option for Claude plugins**

"Share" is an option in the three-dot "..." menu next to a plugin at Customize > Plugins in Claude. When plugin sharing is on for the organization, it lets a user share a plugin they uploaded or created in Customize. Recipients can be specific colleagues on Team and Enterprise plans. On Enterprise plans only, the recipient can be a group the organization has already set up, which requires the Share with groups toggle. Plugins added from a marketplace can't be shared.